# Meeting minutes: cost review for two Claude API services

**Item 1: ticket assistant, moved from Claude Opus 4.8 to Claude Opus 5.** Spend rose after the move, with the system prompt untouched. The group noted Anthropic's August 2026 support-desk evaluation, in which unchanged prompts cost 36% more per ticket on Claude Opus 5 at equal accuracy. An audit that removed patterns written for older models then cut cost 14% and raised correct resolutions from 92% to 97% (95% confidence interval for the gain: 3 to 8 points).

*Action:* for cost, remove "verify twice" (a third off on Claude Opus 5) and "be maximally thorough" (almost as much). For accuracy, remove any retired thinking setting, contradictory rules, and hand-rolled scratchpad; each removal restored 7 to 11 points.

**Item 2: review agent on Claude Opus 5.5.** The agent uses the 1-hour prompt cache, and about one turn in ten follows a pause. One proposal was keep-alive requests, `max_tokens: 1` calls that refresh the 5-minute cache during a pause. With 5% and 10% of turns paused, Anthropic measured savings of 8% to 13% at the default `medium` effort and 10% to 18% at `high`, or about 10% to 15% net of between-session noise. With a pause before every turn, keep-alives cost 9% to 10% more at 20 minutes and 56% to 58% more at 45.

*Action:* trial keep-alives and monitor the pause pattern.

**Item 3: Claude Sonnet 5.5 as a candidate.** Its list prices per million tokens are half those of Claude Opus 5.5: $2 against $4 USD for input, $2.50 against $5 for 5-minute writes, $4 against $8 for 1-hour writes, $0.10 against $0.20 for cache reads, and $10 against $20 for output.

*Action:* give the forecast a cache-read price per model, and compare on cost per completed task.